Claude artifacts support team editing through a shared link. An artifact is something Claude makes for a user, and once the link is shared, a team can work on the same doc, deck, design, or dashboard together with Claude. The link is private by default. Anthropic describes this capability under the heading "Edit with your team".